`advisorModel` and `--advisor` both select the advisor model in Claude Code, and they behave differently when the `availableModels` allowlist blocks the choice. A blocked `advisorModel` setting disables the advisor for the session. A blocked `--advisor` flag makes Claude Code exit with an error at launch. Background sessions are the exception to the exit: they start without the advisor.